**Q: My code reads `delta.text` on each `content_block_delta` from the Claude Messages API and sometimes crashes because the key is missing. Why isn't it always there?**

Only one of the five delta types has a `text` field. Check `delta.type` first, then read the matching payload:

| `delta.type` | Payload field |
|---|---|
| `text_delta` | `text` |
| `input_json_delta` | `partial_json` |
| `citations_delta` | `citation` |
| `thinking_delta` | `thinking` |
| `signature_delta` | `signature` |

`partial_json` is a string, not a parsed object. `text`, `thinking` and `signature` are strings too, while `citation` is an object. In Python, on parsed JSON events:

```python
if event["type"] == "content_block_delta":
    delta = event["delta"]
    if delta["type"] == "text_delta":
        print(delta["text"], end="")
```